The measured search plan for a Claude API workload fits in about a screenful. It tells the user what will run on the eval, in what order, how long it will take, the price as a range, and what they will have at the end. It also covers the levers (latency changes) that are in, the levers that are out with reasons, the budget for measuring and the cost limit per task. A user who named a budget and said not to wait has already agreed it.